**Troubleshooting: a 400 error after moving C# code to a newer Claude model**

*Symptom.* A request sent with the Anthropic C# SDK returns a 400, and its message list ends with an `AssistantMessageParam`.

*Cause.* Placing an assistant message last in the input is called prefilling. These models don't support it and reject such requests with a 400:

- Fable 5, 5.1 and 5.2
- Mythos 5, 5.1 and 5.2
- Opus 4.6 and later
- Sonnet 4.6 and later
- Claude Haiku 5.5

*Fix.* Remove the trailing `AssistantMessageParam` and use structured outputs, which are configured through `OutputConfig.Format`.

*Worth cleaning up in the same pass.* Code that generates long responses may carry an `output-128k-*` beta header or call the beta namespace only for that purpose. Neither is needed on Claude 4+ models, where 128k output is native. Use `client.Messages`, set `MaxTokens = 128000`, and stream the response.

*A different problem that can look similar.* If the call returns a response but the expected answer is missing, inspect `StopReason`. The value `"refusal"` means the request was declined, and the response then carries a structured `StopDetails` object holding a category and an explanation:

```csharp
if (response.StopReason == "refusal" && response.StopDetails is { } details)
{
    Console.WriteLine($"Category: {details.Category?.Raw()}");
    Console.WriteLine($"Explanation: {details.Explanation}");
}
```

The prefill failure is an error caused by the shape of the input, while a refusal is reported inside the response through these two properties.